Midway through a refactor of an inventory app, Kofi watched a notice appear in Claude Code: "Usage limit reached · wrapping up". Claude Code kept editing for a short while, and he wondered whether his five-hour session limit was being ignored.

He was seeing the Claude Code wrap-up allowance. When a subscriber on a plan such as Pro or Max reaches the five-hour session limit while Claude Code is partway through a response, it may keep working briefly to finish the step in progress instead of stopping mid-step.

The allowance is small and capped, and what it uses counts toward the weekly limit. It covers only a response already in progress, so a new message that Kofi sends after reaching the limit doesn't qualify. It is rolling out gradually and may not be available on every account yet.